**Reviewing a change request that adds a customer-managed key**

*Q: I approve changes for our Claude Platform workspaces. This one is labeled "low risk, encryption only." Should I push back?*

Yes, because attaching a customer-managed key (a key you hold in your own key management service) changes more than encryption, and the attachment is permanent. It can turn on Access Transparency for that workspace, and Access Transparency can't be turned off. On Claude Platform, the workspace also loses the option of switching to **Legacy ZDR**. Some features stop being available once a key is attached. Anthropic recommends reading "What changes with a key" in the customer-managed encryption keys guide beforehand, so ask the requester to compare that list with the features the workspace uses before you approve.